**Compaction in Claude Code: instructions that persist**

Compaction, the step where Claude Code summarizes conversation history to fit the context window, leaves several sources of instruction in place. The system prompt and the output style both still apply afterward. Four items are reloaded from disk: the project-root CLAUDE.md, unscoped rules (rules without `paths:` frontmatter), auto memory, and the plan Claude wrote in plan mode.